No workspace can be on Enterprise Frontier Safeguards (EFS), which is in beta, without a bucket that your organization owns. The encrypted prompts, responses, and model reasoning known as Sealed Safety Data have to be written to your cloud account, an arrangement named customer-owned storage. To meet the requirement, open the workspace's Data retention page in the Claude Console and make a selection under **Sealed Safety Data storage**. The bucket selected there is the Safety data bucket.